# Worked example: reading a List RBAC Group Members response

List RBAC Group Members is a beta organization endpoint in the Claude API, open to Claude Enterprise organizations only. It returns the members of one RBAC Group. Here is a sample response with status 200:

```json
{
  "data": [
    {
      "created_at": "2024-10-30T23:58:27.427722Z",
      "email": "user@example.com",
      "rbac_group_id": "rbac_group_012rppKaSVsmTo6NqRDXQXNF",
      "type": "rbac_group_member",
      "user_id": "user_01WxYzAbCdEfGhJkMnPqRsTu"
    }
  ],
  "has_more": false,
  "next_page": "eyJjdXJzb3IiOiAicmJhY19ncm91cF8wMSJ9"
}
```

Start at the outer level, where there are three keys. `data` is an array, `has_more` is a boolean, and `next_page` holds either a string or null. The last two concern paging, and the members themselves are all inside `data`.

Every element of that array has the type `BetaRBACGroupMember`. This sample contains one element, with five fields:

- `created_at` is a timestamp, here `2024-10-30T23:58:27.427722Z`.
- `email` is the address `user@example.com`.
- `rbac_group_id` names the group, and the sample ID opens with the prefix `rbac_group_`.
- `type` has the value `"rbac_group_member"`.
- `user_id` names the user, and the sample ID opens with `user_`.

Two names are easy to confuse. `BetaRBACGroupMember` is the reference's name for the item type, while `"rbac_group_member"` is the string that actually appears in the JSON under `type`. Code that inspects a member's `type` field should compare it with the lowercase string.

Since `has_more` is `false` here, no more results follow in the requested direction.